A manufacturer wants Claude's inventory actions to go only to its own parts server. The engineer's first rule approves any call with no listed address, and it trusts any address that looks right.

Inference hooks, available only to Claude Enterprise organizations, give her AI security server better evidence. In a tool call frame, the request that lists Claude's tool calls for an allow or deny verdict, `tool_info.origin` appears on some third-party tools. It gives the scheme, host, and non-default port of the server's URL, and it can be a private or local address, `localhost` included. An absent `origin` means unknown, not safe, so her first rule needs fixing.

Every tool with `origin` also has `verified_origin`. It is `true` only when Anthropic connects to the server itself. A `false` value means only that Anthropic hasn't confirmed the origin. She should trust the address only when `verified_origin` is `true`.